Claude Fable 5.1 is the Anthropic model that succeeds Claude Fable 5. The claude.com changelog announced it for three kinds of work: long-running agentic coding, knowledge work, and research. It arrived together with a second model, Claude Mythos 5.1, which ships for Project Glasswing participants. Fable 5.1 keeps the price of its predecessor, at $10 / $50 per million tokens.